When the person who created a SCIM token stops being an active tenant administrator, Claude for Government flags the token on the **Identity and access** page with the mark **Needs replacing**, which release 2026.11.24.1 introduced. That release also began emailing tenant administrators about two kinds of event: a changed address for a tenant administrator or Primary Owner, and a tenant administrator's account being turned off or on. The emails go out when directory sync (SCIM) made the change.